**Team naming convention vs. the MCP tunnel chart**

*Our Helm releases are named after the owning team, so this Claude Enterprise MCP tunnel stack would be `payments`. Any downside?*

Yes: the documented MCP tunnel commands won't find your resources. When the Helm release name doesn't contain `mcp-tunnel`, the Deployment, Secret, and Job names start with `<release-name>-mcp-tunnel`. A release called `payments` would produce names beginning with `payments-mcp-tunnel`, which isn't what those commands look for.

Keep `mcp-tunnel` in the release name. If an install named exactly `mcp-tunnel` already exists, don't reuse that name, because doing so can replace the running stack. Pick one such as `mcp-tunnel-3`, and use it in place of `mcp-tunnel` in each command for the new install.